A team runs a résumé-editing service on the Claude API and wants each job seeker's requests kept distinct at Anthropic. The tech lead asks for a checklist before the sprint begins.

User profiles are the feature to set up. They let Anthropic tell apart the traffic of end customers, here the job seekers who use Claude through the service. The setup starts with two steps:

1. Create a user profile for each end customer, and send that profile's ID on every request made for them.
2. Check that end customers' requests carry a user profile ID.

"Every request" covers all calls made for a job seeker, so the cover-letter feature sends the ID as well as the résumé editor. A third step applies if the organization offers its end customers zero data retention (ZDR) in promptable offerings on certain models.